An architecture firm's developer wants three checkpoints on staff use of Claude: before a question is processed, before Claude's requested tools run, and before a file is stored. Inference hooks, available only to Claude Enterprise organizations, cover these by sending request bodies called frames to the firm's AI security server, which answers allow or deny.

The top-level `type` field tells the three events apart:

- `"prompt"` is sent once for each governed inference request, before inference starts.
- `"tool_call"` is sent when a model response contains tool calls, before any of them runs, in organizations that have **Validate tool calls** on.
- `"file"` is sent for a file that a file check covers, before the file is stored, in organizations that have **Check files** on.

The developer branches on `type` in the handler, and the firm needs both settings on to receive the second and third kinds.